Hardening an MCP tunnel involves people as well as machines. Whoever holds admin rights in the Claude Console can alter an organization's tunnels, its federation rules and its service accounts, because the Console is the place where each of them is managed. Those admins should be subject to the session controls defined in the organization's identity provider. For Claude Platform MCP tunnels (research preview), the way to achieve this is to enable SSO for the organization.